**ZDR eligibility of the MCP connector**

Zero data retention (ZDR) arrangements do not cover Claude's MCP connector, the beta feature that lets Messages API requests reach remote Model Context Protocol servers through the `mcp_servers` parameter. Its eligibility status is not eligible. Anthropic's standard data retention policy applies to whatever data is exchanged with those servers, and that explicitly includes the definitions of MCP tools and the results of executing them.